Priya maintains a nightly evaluation script that calls the Claude API with a key from her company's Claude Console account. Inside a Claude Code session that connects through the company's self-hosted Agent Proxy (the HTTPS proxy that runners and sessions connect to), the script gets a 403.

The key isn't necessarily bad. A program in a session that calls the Claude API with another organization's key can fail with a 403. Sessions run in the claude.ai organization, so even Priya's own Console keys count as belonging to another organization.

Her administrator can allow it by adding the Console organization's full ID (UUID) to `SELF_HOSTED_AGENT_PROXY_EXTRA_ALLOWED_ORG_IDS` on every copy of the proxy and restarting. Only organizations the company controls belong there, because every session behind the proxy can send data to them. Some calls can still fail afterward.